**Q: I haven't settled on a promotion yet. Can Claude just come up with a plausible discount or guarantee to make my ad punchier?**

Not under the ad-manager skill in Anthropic's Small Business plugin. The skill tells Claude never to invent a price, guarantee, discount or credential in an ad. Its test is whether the owner has said it: "If the owner has not said it, it does not go in the ad." The skill describes this as "a legal exposure, not a style preference." So if you want a discount or a guarantee in the copy, decide on it and tell Claude yourself. The rule is one of several that the skill's ad copy reference lists for keeping ads out of trouble.